Marcus cleans windows across ten neighboring towns. A friend suggests writing one page, copying it ten times and changing only the town name, so that he appears local everywhere. It would take an afternoon, and Marcus wonders whether it is worth doing.

The seo-ai-visibility skill in Anthropic's small-business plugin advises against it. Its content rewrite guide states the rule for location pages, meaning pages devoted to one place a business serves, as "Real local pages, or none." Ten pages with the town name swapped are duplicate content. The guide names two consequences: search engines discount such pages, and AI assistants learn nothing from them. Marcus therefore has two options for each town. He can write a page with something true and specific to that place, or he can skip the page and list the town on his main service-area page.